Claude for Nonprofits is the offering through which eligible nonprofit organizations can get discounted pricing on Claude. The discount applies to the Team and Enterprise plans, which are the plans for organizations using Claude with a team. The individual plans (Pro, Max, and Ultra) have no standard discounted pricing.